**My Python agent crashes with "Failed to start Claude Code: ..." even though the file is there. What does that mean?**

The Python Claude Agent SDK runs the Claude Code CLI as a subprocess. This message means it located a file at the resolved CLI path but could not launch it. The exception type is `CLIConnectionError`, and the text follows this shape:

```
Failed to start Claude Code: <detail>
```

Whatever appears in place of `<detail>` comes straight from your operating system, so read it as the OS explaining why the launch failed.

If you also maintain a TypeScript version of the agent, expect different handling. The TypeScript Agent SDK rejects the message iteration with an error that has no SDK class attached, so there is no `CLIConnectionError` to catch there.